# Lab Exercise: Controlling Claude's Output Language in Python

This lab uses the Anthropic Python SDK and Claude Opus 5.6. The `system` parameter holds the system prompt, an instruction that applies to the whole conversation.

## Step 1: Fix one language

Run this baseline, which directs Claude to reply in French no matter what language the user types.

```python
import anthropic

client = anthropic.Anthropic()

message = client.messages.create(
    model="claude-opus-5-6",
    max_tokens=1024,
    system="Always respond in French, regardless of the language the user writes in.",
    messages=[{"role": "user", "content": "How do I reset my password?"}],
)

print(message.content)
```

## Step 2: Let the user choose

Suppose a settings screen supplies the language at runtime. Build the system prompt from that value, so that Claude is not left to infer it from the user's message.

```python
chosen = "Japanese"
system_prompt = f"Always respond in {chosen}, regardless of the language the user writes in."
```

Pass `system=system_prompt` and run the call again.

## Step 3: Ask for fluency

Extend the prompt with a sentence telling Claude to use "idiomatic speech as if it were a native speaker." This wording is a way to get more fluent output. Compare the two replies.

## Step 4: Translate a pair

Translation between two specific languages needs both named. Set the system prompt to `Translate the user's message from German to Korean. Respond with only the translation.` and send a German sentence.

## Step 5: Review

Check your prompts against the three best practices for multilingual content: provide clear language context, use native scripts, and consider cultural context. Then apply general prompt engineering guidance, which improves output quality further.